The cold-start interview that sets up Anthropic's ai-governance-legal plugin, in the claude-for-legal repository, explains why non-lawyer users get research framing and pauses before legally consequential steps. "This isn't a disclaimer," the script says. It describes the approach as the plugin knowing the difference between what it is good at, namely research, organization and structure, and licensed legal judgment about the user's specific situation, which a tool can't give. The script closes the point this way: "A few hours of a lawyer's time at the right moment is usually cheaper than the mistake."